# Design note: keeping file, resource and session IDs apart in Go

Code that works with files in Claude Managed Agents handles three identifiers, and the Anthropic Go SDK (`github.com/anthropics/anthropic-sdk-go/v2`) expects each one in a particular place. Most of the calls below belong to the SDK's beta surface, `client.Beta`.

**The file ID** names an uploaded file. It is the input for attaching a file to a session that is already open: `client.Beta.Sessions.Resources.Add` takes the session ID positionally and the file ID inside the embedded `BetaManagedAgentsFileResourceParams`.

**The resource ID** names the attachment itself. `Add` returns a session resource whose ID starts with `sesrsc_`, such as `sesrsc_01ABC...`. Detaching requires this value rather than the file ID, so it is worth storing next to the file ID as soon as `Add` returns.

**The session ID** changes position from call to call. It comes first in `Add` and in `Sessions.Delete`, but in `Resources.Delete` it moves into the params struct and the resource ID takes the positional slot.

```go
res, err := client.Beta.Sessions.Resources.Add(ctx, session.ID, anthropic.BetaSessionResourceAddParams{
    BetaManagedAgentsFileResourceParams: anthropic.BetaManagedAgentsFileResourceParams{
        FileID: file.ID,
    },
})
if err != nil {
    panic(err)
}

if _, err := client.Beta.Sessions.Resources.Delete(ctx, res.ID, anthropic.BetaSessionResourceDeleteParams{
    SessionID: session.ID,
}); err != nil {
    panic(err)
}

if _, err := client.Beta.Sessions.Delete(ctx, session.ID, anthropic.BetaSessionDeleteParams{}); err != nil {
    panic(err)
}
```

IDs also determine the on-disk layout for downloaded session files. Each file's `Filename` was picked by the agent or by whoever uploaded it, so the local path should be built from IDs instead: a directory from `filepath.Join("session_files", session.ID)` and, for a listed file `f` whose bytes are in `data`, a write with `os.WriteFile(filepath.Join(outDir, f.ID), data, 0o644)`.